**Q: Does config-guide cover every chat surface, and can it edit files for me?**

No on the first point: the config-guide skill, which is the reference for configuring @Claude agents in the claude-tag-troubleshoot plugin, says it is currently written for the Slack surface. Its wording is "This guide is currently written for the **Slack** surface."

As for editing, the only tool that the skill's frontmatter (the metadata block at the top of its SKILL.md) lists is Read:

```yaml
name: config-guide
allowed-tools: Read
```

That matches how config-guide works. Its SKILL.md directs Claude to read a reference file on the topic the user raised and then explain the @Claude configuration involved.